**Q: My understanding is that every Zoom OAuth flow needs a person to approve something at some point. Is that right?**

No, only two of the four do. According to the Zoom plugin's OAuth flows guide in Anthropic's knowledge-work-plugins repository, Server-to-Server (S2S) OAuth and the Chatbot flow need no user interaction at all. The guide classes them as two-legged flows, meaning that the app acts on its own.

User OAuth and Device Flow are three-legged: a user authorizes the app. They differ in where that happens. With User OAuth the user acts in a browser. With Device Flow the user acts on a separate device, entering a short code there while the original device polls Zoom until the authorization is complete.